**Planning two Claude Managed Agents agents, one for built-in tools and one for our MCP server's tools, since I assume they can't mix. Sound right?**

One agent can hold both. Send this body to `POST /v1/agents` with the `anthropic-beta: managed-agents-2026-04-01` header:

```json
{
  "name": "MCP Agent",
  "model": "claude-opus-5-6",
  "mcp_servers": [
    { "type": "url", "name": "my-tools", "url": "https://my-mcp-server.example.com/sse" }
  ],
  "tools": [
    {
      "type": "agent_toolset_20260401",
      "default_config": { "permission_policy": { "type": "auto" } },
      "configs": [
        { "name": "web_fetch", "enabled": false },
        { "name": "web_search", "enabled": false }
      ]
    },
    { "type": "mcp_toolset", "mcp_server_name": "my-tools" }
  ]
}
```

`agent_toolset_20260401` is the built-in toolset, and `mcp_toolset` brings in the MCP tools. Both web tools are off; enable them only when the job needs the web. Under the `auto` permission policy, a call can pause for your approval. Answer `deny` when nobody is watching the run, and never answer `allow` to every paused call.